Debugging Claude Code's API traffic can call for the complete content of each request and each response. Release 2.1.111 supplied a way to get both: the full request bodies and response bodies are emitted as log events through OpenTelemetry. The behavior is controlled by an environment variable added in that release, named `OTEL_LOG_RAW_API_BODIES`.